Adding a company with a different business model to a peer group counts as a mistake in comparable company analysis, and so does piling on metrics that have no clear purpose. Documentation gaps count too: relying on outdated data without saying so, leaving out available links to SEC filings or data sources, and entering typed-in numbers with no comment that cites where they came from or explains the assumption. This list of things to avoid comes from Anthropic's comps-analysis skill, part of the market-researcher plugin in the financial-services repository.